The infringement-triage skill of Anthropic's ip-legal plugin, found in the claude-for-legal repository, gives Claude a list of points for the "former employee fact pattern" in trade secret misappropriation. Claude is to examine the new employer, any overlapping work, the timing of the departure, the documents taken and whether they were returned, access logs, and recruiting channels. It also looks at assignment and invention-assignment agreements.